A service account is the identity that a service account key acts as on Claude Platform. When an integration moving off a legacy workspace key needs a new one, an organization admin makes it in the Claude Console, on the Service accounts page at `platform.claude.com/keys/service-accounts`. That admin's job includes a second action: adding the service account to the workspace. A service account key works in one workspace or in the workspaces where the service account's role allows API use.